A sales reporting tool has two kinds of heavy requests. One walks through a long list of customer accounts with a lookup for each. The other pulls a huge order export when the user wants only the late shipments. The developer is deciding whether ordinary tool calls on the Claude API are good enough.

Both cases favor programmatic tool calling, in which Claude writes a script that calls tools from inside the code execution container. It is the better choice over standard tool use in two situations: when many tool calls are chained, and when intermediate results are large and should be filtered before they reach the context window.

The account walk matches the first, since standard tool use costs a round trip of latency and tokens per call. The order export matches the second, since the script receives the export and returns only its final output to Claude.